A spreadsheet ranks candidate setups for a language-school lesson planner from cheapest to dearest. Its author filled it in by assuming every setting of a weaker Claude model costs less than any setting of a stronger one.

Only part of that ordering has measurement behind it. Picture a grid with model tiers as rows and effort notches, low to high, as columns. Inside one row, cost rose with effort in every row of both measured programs behind the staircase method, so sorting a single tier's cells by effort is well supported. Between rows there is no such clean order, because the measured cost bands of different tiers can overlap. A stronger tier at low effort is frequently the cheapest configuration. The author should replace the cross-tier guesses with costs measured on the lesson planner's own eval.